**Q: Why does one of my Claude Code sessions keep holding messages from my other sessions for approval, while another takes them right away? I haven't configured anything.**

The two sessions are probably in different permission classes. When no `crossSessionInbound` value applies (the setting for incoming cross-session messages), Claude Code's default works like this:

- **The receiver prompts for permissions:** each message is delivered. One is held for your approval only when the sender identifies itself as bypassing permission prompts.
- **The receiver bypasses permission prompts:** each message is held for your approval, unless the sender identifies itself as also bypassing.

A session that keeps holding messages is therefore either bypassing prompts and hearing from senders that don't identify as bypassing, or prompting and hearing from a bypassing sender.